`morning-plant-pulse`, a skill in the Claude for Manufacturing plugin, publishes its Operations Command Center dashboard in one of two sequences. If the dashboard exists, Claude is told to `read` it, `query` its `pulse_days` collection of stored day records, `set` the new day record, compute the trend from the stored records in code, and publish to the same `url`. On the first run, Claude back-fills earlier days, publishes with `capabilities: {db: {}}` and the fixed title, `batch`es the records against the new URL, writes that URL to the `## Dashboards` line on the Open work page, and then `open`s the dashboard.